A Claude Code plugin author who wants one full bash script showing how to load settings from a `.claude/plugin-name.local.md` file, with defaults, validation and error recovery combined, can find it in the anthropics/claude-plugins-official repository on GitHub. It is the "Complete Example" at the end of `parsing-techniques.md`, a reference belonging to the plugin-settings skill of Anthropic's plugin-dev toolkit. The reference itself describes the result as robust settings handling.